A managed-services technician looks after Claude for several customers. His forced-logout script works for one of them, but for another the identical request fails with `400`, even though the beta header is present.

The difference can lie in the organization. The Claude API's Sign Out User endpoint (`POST /v1/organizations/users/{user_id}/sign_out`) is in beta for Claude Enterprise organizations. In an organization where it is not enabled, a request returns `400` with the error code `organization_not_enrolled_in_beta`. The code appears at `error.details.error_code` in the response body, and the message names the beta value that the endpoint requires, which is `admin-user-sign-out-2026-10-08`.

Sending `anthropic-beta: admin-user-sign-out-2026-10-08` is necessary on every request, but the header alone is not enough: the beta also has to be enabled for that customer's organization. The technician's script can check for this code and report it by name.